After retiring an inherited access rule, a new team member wants to record what incoming identities it checked for and which account received the tokens. Two nested objects in the Claude API's Archive Federation Rule response hold this. The example `FederationRule` returned by `POST /v1/organizations/federation_rules/{federation_rule_id}/archive` shows them with placeholder values:

```json
"match": {
  "audience": "audience",
  "claims": { "foo": "string" },
  "condition": "condition",
  "subject_prefix": "subject_prefix"
},
"target": {
  "service_account_id": "svac_01SDCCSbTxrXDpWc1phhtcfK",
  "type": "service_account",
  "service_account_name": "service_account_name"
}
```

A federation rule binds an external OIDC identity to Anthropic. Its `match` object carries the conditions the rule evaluates: `audience`, `claims`, `condition` and `subject_prefix`. Its `target` names who the OAuth access token is minted for, here a `service_account` identified by `service_account_id` and `service_account_name`.